**A Grid-stored channel that keeps its Slack-chosen mode**

On an Enterprise Grid, an administrator may find a channel where Claude follows the participation choice that people made in Slack and where nothing can be saved for that choice through the API. This happens because some channels, possibly including one stored under the Grid's ID, can't hold a Claude Tag reply mode of any kind. The setting involved is `reply_mode` in the Claude Tag API, a beta for Claude Enterprise organizations only.